A voice ordering product for restaurants is deployed on both Google Cloud and Microsoft's cloud. The team wants Claude Fable 5.2's speed option in each place and assumes that one shared request setting will cover both.

Fast mode exists on both, but it's selected differently. On Claude Models on Google Cloud, add `speed: "fast"` to the request. This holds for the Anthropic managed offering and for the Google managed one. For the Google managed offering, Google Cloud sets the prices.

Claude in Microsoft Foundry supports fast mode for Claude Fable 5.2 on deployments hosted on Anthropic, and there it has a model ID of its own. Send requests to a `claude-fable-5-2-fast` deployment and leave `speed` out.

The product therefore needs a branch per platform: set `speed` on Google Cloud, and choose the fast deployment on Microsoft Foundry.